**How to finish litigation-legal setup as a firm associate**

These steps apply to an associate completing the `cold-start-interview` skill of the litigation-legal plugin, from the GitHub repository anthropics/claude-for-legal. The skill produces a practice profile in the plugin config.

1. **Answer the gap summary.** Claude pauses after the interview to recap what it captured and to list skipped sections, blank placeholders and deferred questions, singling out the most important gap with a reason. It is instructed not to write until you reply. Fill the gaps on the spot, or handle them later by editing the plugin config or running:

   ```
   /litigation-legal:cold-start-interview --redo
   ```

2. **Know what your profile holds.** The `firm-associate` role gets case theory, pivot fact (the fact the case turns on), partner review and seed brief (a prior brief in house style). You will not find reserve, board-memo or ASC 450 sections, nor the solo fee and retainer sections.

3. **Accept the capability list if you lack a first task.** After writing, Claude offers a specific list of what the plugin does best. The offer targets two problems at once: the cold-start problem of not knowing what to do first, and the value-prop problem of not knowing what the plugin can do. If you named a concrete first task during the interview, Claude skips it.

4. **Pick a command.** The list includes `/litigation-legal:deposition-prep`, which assembles documents, topics, impeachment and exhibits into an outline tied to your case theory. It also includes `/litigation-legal:demand-draft`, which drafts a demand letter with a privilege / FRE 408 gate, outputs .docx, gives a post-send checklist and offers to create a matter.

5. **Check the pivot fact.** Claude closes by asking whether it captured the pivot fact correctly and what your next deadline is, and proposes starting there.